**Letter to a colleague who inherited our Claude Fable effort setting**

You asked why I would not copy `medium` across when we test Claude Fable 5.2. Effort is the Claude Platform lever that exchanges cost for intelligence, and the same level paid off differently on the two Fable versions in Anthropic's DeepResearch Bench II measurement of November 3, 2026. That benchmark grades research agents against expert-derived rubrics. Anthropic ran each version at `low`, `medium`, and `high` on the Messages API with adaptive thinking, 3 runs per setting with one attempt per task. Claude Fable 5.2 was still unreleased. Everything below refers to the 44 tasks that all settings answered and the judge fully graded.

On Claude Fable 5.1, `medium` captured most of what effort could add. It gained 1.9 points over `low` (95% interval 0.6 to 3.1) while cost per task rose from $3.85 USD to $4.77 USD. Going to `high` cost $6.10 USD and reached 2.3 points over `low` (1.3 to 3.3).

Claude Fable 5.2 had a different shape. Its `low` setting scored 54.5% at $1.50 USD, and `medium` scored 55.0% at $2.20 USD. The difference, taken before rounding, was 0.6 points with an interval of -0.6 to 1.8, so it includes zero. The clear gain came at `high`: 3.3 points over `low` (1.7 to 4.9), for 3.2 times the cost.

Budget for a quality check on the version change too. At matching effort, Claude Fable 5.2 cost 61% less per task than Claude Fable 5.1 at `low`, 54% less at `medium`, and 20% less at `high`. Its scores were lower by 5.8, 7.0, and 4.7 points in that order, and none of those 95% intervals reached zero. Please run all three levels on our own tasks before switching.